**As a Claude Console Admin, can I just add one specific person myself rather than have them search for our org at signup?**

Yes. An Admin can add a person directly to the Console organization from the Members page at platform.claude.com/settings/members.

This is an alternative to organization discovery, the feature in which people who sign up with a business email address find the organization themselves and then request to join or are added automatically. Discovery is managed on the Security page, while adding someone directly happens on the Members page. A third route is an email invitation, which an Admin or an existing member of the organization may send.